Before rolling back a migration because the review bot now reports a smaller share of known bugs, look at what the bot's prompts were tuned for. Internal evals show Claude Opus 4.8 with higher precision and higher recall than prior models, and its bug finding is meaningfully better. If the code-review setup was tuned for an earlier model, an initial dip in recall is likely not a capability regression. The likely cause is a harness effect.